**How much time does leading an MCP Working Group take?**

Plan on 2-3 hours per week. SEP-2149, the Model Context Protocol's group governance and charter proposal (created 2025-01-15, Final), requires Working Group (WG) Leads to commit that much time to WG activities. The weekly figure is an additional requirement specific to WG Leads. It sits on top of the requirements they share with Facilitators, the people who lead Interest Groups, such as holding at least Member status on the MCP Contributor Ladder and committing to run the group's operations. The number comes from the design as accepted, and SEP-2149 doesn't include changes made after finalization.